Debugging an agent run does not always call for a script. To read the transcript of a Claude Managed Agents beta session, see stats for each tool, look at its threads or find out the cost, open the session viewer in the Console. When a teammate should look at one particular event, share a deep link that ends in `?event={event_id}`, with the ID of that event substituted.